When a chemistry homework helper gets a request declined, its retry code resends the conversation to another model. It also has a cost-saving rule that passes simple follow-ups to a different model. Both paths were written for Claude Fable 5.1, and the developer is now adopting Claude Fable 5.2.

These two mechanisms are a fallback and a model router, and each needs its own review in this migration. The reason is that most models can't read Claude Fable 5.2's thinking blocks, the parts of a response that hold its reasoning. A handoff may therefore continue without that reasoning. Going from Claude Fable 5.2 back to Claude Fable 5.1, for example, drops the blocks and raises no error.

The developer lists every model-to-model hop that the retry code and the router can make, then confirms for each one whether Claude Fable 5.2's reasoning is preserved.